A language-school platform connects its lesson-scheduling MCP server to Claude through a tunnel. The team assumes that someone else refreshes the server certificate, and one engineer has penciled in a container restart for whenever the file changes.

Neither assumption holds for a Docker Compose deployment of MCP tunnels on Claude Platform (research preview). The operator is responsible for watching the server certificate's expiry and renewing it before that date, so the team needs its own monitoring.

The restart can be dropped. In both the programmatic-access flow and the manual flow, the tunnel's proxy polls the file named in `tls.cert_file` and reloads it automatically. The setting appears in `config/mcp-proxy.yaml`:

```yaml
tls:
  cert_file: /data/tls.crt
  key_file: /data/tls.key
```

Once the renewed certificate is in place, the proxy picks it up on its own.